**Design note: a tool-using triage agent that may change models mid-request**

*Context.* The agent sorts incoming bug reports. It calls Claude Sonnet 5.6 on the Messages API through the SDK's beta tool runner, with strict tool use turned on and a chosen effort level. We plan to add server-side fallback (beta, `server-side-fallback-2026-07-01`), so that a request declined by a safety classifier is retried on another model in the same call. Three parts of the existing design interact with it.

*1. Schemas can end the chain.* Structured outputs and strict tool use both tie the output to a schema. With either one, a refusal can come back with no further fallback attempt. Setting `fallbacks` therefore doesn't remove our need to check for a `stop_reason` of `refusal`.

*2. The tool runner puts us on a thread.* The beta tool runner uses a message thread by default, and on a thread the API might skip a fallback model. We shouldn't assume that every model we list will be tried.

*3. Settings can change silently.* If the model that takes over doesn't have the effort level that we request, it applies its own default and the API raises no error. The same holds for a thinking type or fast mode that the fallback model lacks.

*Decision.* We adopt the feature and keep the refusal branch, which sends the report to a human queue. For each request we log `response.model` and whether `usage.iterations` holds a `fallback_message` entry, the sign that a fallback model ran. Those results get reviewed separately, because they may have been produced under different settings.